**Q: Which release of the C# Vertex package do I need for claude-fable-5? A teammate also mentioned claude-mythos-5. Did those arrive separately?**

They arrived together. Version 0.5.0 of Anthropic.Vertex, the Vertex AI package of the Anthropic C# SDK, was released on 2026-06-09 and added support for both claude-mythos-5 and claude-fable-5.

The same change included support for server-side fallbacks on refusal, meaning fallbacks handled on the server side when a request is refused. Version 0.5.0 also added client-side fallbacks middleware for API providers that do not support server-side fallbacks. If your project is still on 0.4.0 (2026-05-05) or older, it predates support for these two models, so update the package.